**Where are my gene counts after an rnaseq run? There are a lot of folders in here.**

Look in `results/star_salmon/`. The nextflow-development skill, from the bio-research plugin in Anthropic's knowledge-work-plugins repository, names two key outputs for the nf-core rnaseq pipeline, and both are in that folder. Gene counts are in `results/star_salmon/salmon.merged.gene_counts.tsv`. TPM values are in `results/star_salmon/salmon.merged.gene_tpm.tsv`. The names differ only at the end, `gene_counts` versus `gene_tpm`, so check which one you are opening. The skill lists these files in Step 6 of its workflow, where outputs are verified after the run completes.